Priya leads a four-person backend team and retypes the same review request into Claude Code several times a day. She wants a short name she can type instead.

Claude Code slash commands fit this need, and Anthropic's GitHub repository anthropics/claude-plugins-official has starting points. Its plugin-dev plugin includes a command-development skill, whose examples file `simple-commands.md` collects basic slash command patterns for common use cases such as code review, security review, testing, documentation, Git status, deployment and file comparison.

Each example is a Markdown file kept in `.claude/commands/`, and the file name without `.md` is what she types after the slash. A prompt saved as `.claude/commands/review.md` is run like this:

```
> /review
```

In the same way, `.claude/commands/git-status.md` becomes `/git-status` and `.claude/commands/deploy.md` becomes `/deploy`.